**Q: One phase of my Claude flowchart is too thin. Rest is fine. Can I deepen only that part?**

Yes. Claude can expand one section of a flowchart with more steps while the other sections keep their present level of detail. In your follow-up message, name the section, list the steps to add, and tell Claude to leave the rest alone. For example:

```
The implementation phase has a lot more steps than shown. Can you expand that section to include: technical discovery call, sandbox setup, data mapping session, initial configuration, testing phase, and training? Keep the other sections at their current level of detail.
```

You get extra depth in the implementation phase, and the other phases stay as summarized as they were.